**Q: Claude Science desktop app, Linux. Which packages, and is Ubuntu 22.04 OK?**

The sandbox of the Claude Science desktop app (now closed, with Claude Science moved into Claude) depends on bubblewrap 0.8.0 or later and socat. The install command depends on your distribution:

```bash
# Ubuntu or Debian
sudo apt-get update && sudo apt-get install -y curl bubblewrap socat
# Fedora or RHEL
sudo dnf install -y curl bubblewrap socat
# Arch
sudo pacman -S curl bubblewrap socat
```

Ubuntu 22.04's repositories don't carry a new enough bubblewrap, while Ubuntu 24.04's do. Whichever distribution you use, run `/usr/bin/bwrap --version` before starting Claude Science and confirm that it reports 0.8.0 or later. Standalone access to the app ended on December 16, 2026, or January 8, 2027 for Enterprise.